**Q: Before I write separate models for vault, webhook and workspace events from Claude's Compliance API, is there a set of fields they all share?**

Yes. The platform vault, webhook endpoint and workspace activity objects that `GET /v1/compliance/activities` returns in `data` have a common core. Each includes an `actor`, which is an APIActor, a UserActor, an UnauthenticatedUserActor or one of 9 more actor types.

Each also defines five optional fields. `type` names the activity, for example `platform_vault_deleted`. `id` and `created_at` are optional strings, while `organization_id` and `organization_uuid` are optional strings that may also be null. Put these in a base model and add the specific identifiers on top, such as `vault_id`, `webhook_endpoint_id` or `workspace_id`.